Server-to-Server OAuth, the Zoom OAuth type that uses admin-level scopes without user login, is recommended for two use cases in the scopes reference of the Zoom plugin for Claude (anthropics/knowledge-work-plugins). The first is backend automation with no user login. The second is a bot that creates meetings for users. The example scope, or requested permission, is the same for each: `meeting:write:admin`.